A communications specialist wants slides and other materials to carry a company's look, and asks how an instruction file can tell Claude when that styling is relevant. The `brand-guidelines` skill, the second example in Anthropic's November 19, 2025 article "How to create Skills", does this for Anthropic's own brand. According to the article, a skill's name and description are the only parts of its SKILL.md file that influence triggering, meaning whether Claude calls the skill. This description reads:

```
description: Applies Anthropic's official brand colors and typography to any sort of artifact that may benefit from having Anthropic's look-and-feel. Use it when brand colors or style guidelines, visual formatting, or company design standards apply.
```

The first sentence says what the skill does, and the second lists the occasions for using it.